A sales rep named Tom calls the estimating desk from a customer's parking lot and says only, "They want fifty of the long shaft couplings." No one has filled in the usual request form, and the estimator wants a starting price anyway.

The quote-build skill in the Claude for Manufacturing plugin handles a missing intake form by treating the request as a minimal intake. The part and quantity are taken as the user stated them. Every other field is set to null and placed on the missing register, the list of open items. The skill then builds from the best basis available and labels that basis, so the estimator knows what the number rests on. If the plant has recorded a placeholder rate, the skill counts it as a set rate for this purpose.